Why would old files remain in an Enterprise Frontier Safeguards (EFS, beta) customer-owned Amazon S3 bucket? An interrupted or repeated write may have left untracked, still-encrypted objects in `media/`, which the monthly cleanup can leave in place. Anthropic's limited window of days for looking through a given day's `slab/` objects may have closed before an object was deleted. The files may also sit in `slab-manifest/`, a prefix that builds up since Anthropic's software deletes nothing there. In all three cases, no lifecycle rule in the setup files removes the objects.